Luca, who develops software for a university library, keeps a side spreadsheet that maps search hits back to their original passages, and he labels every passage with just its paper's DOI. He wants a Claude agent to read the passages directly.

The Claude Cookbook tutorial "Claude RAG agents with LangChain v1" (March 14, 2024; Python, `pinecone-client==3.1.0`) stores that information in Pinecone. Each chunk, a piece of a paper, gets a unique ID combining DOI and chunk number, plus metadata stored with its vector. For a pandas `batch` from the `jamescalam/ai-arxiv2-chunks` dataset:

```python
ids = [f"{x['doi']}-{x['chunk-id']}" for i, x in batch.iterrows()]
metadata = [
    {"text": x["chunk"], "source": x["source"], "title": x["title"]}
    for i, x in batch.iterrows()
]
```

DOI `2401.09350` with chunk 1 becomes `2401.09350-1`. The `text` field matters most for retrieval: the tutorial's search tool queries with `include_metadata=True` and returns `x["metadata"]["text"]` from each match as the retrieved content.